**Reviewing answers before they reach an MCP server**

A user who has filled in a form at a server's request, say seat and room preferences for a trip, gets to look over the data before the Model Context Protocol (MCP) client sends it. If the request looks suspicious, the client also warns the user. Both behaviors protect the user's privacy, and both are part of how clients handle elicitation, the MCP mechanism in protocol version `2026-07-28` by which a server asks the user for specific input while processing a request.